**Data controls API calls: required token and what to do about 404**

Data controls API calls update the key and bucket settings of an Enterprise Frontier Safeguards (EFS) end customer on Google Cloud. Both the API and EFS are in beta. Each update is made with an access token from a user or a service account, and that identity must have the admin role in the platform's Anthropic organization. Should the calls come back with a 404 error, the platform takes the matter to its Anthropic account team.